**If one of MCP's Lead Maintainers quits, the Core Maintainers vote in a replacement, right?**

Not while another Lead Maintainer is still in place. Under SEP-2085 (created 2025-12-05), if one or more Lead Maintainers of the Model Context Protocol project remain after a departure, they are the ones who appoint the successor. When several remain, they decide by majority vote. They also keep governing until the successor is appointed, so the project's governance carries on without disruption. Core Maintainers appoint the successor only when no Lead Maintainers are left. This describes the design as accepted: SEP-2085 is Final, and later changes don't appear in it.